Near the end of a streamed block of Claude's reasoning, the Claude API sends the encrypted thinking once and then closes the block:

```sse
event: content_block_delta
data: {"type":"content_block_delta","index":0,"delta":{"type":"signature_delta","signature":"EqQBCgIYAhIM1gbcDa9GJwZA2b..."}}

event: content_block_stop
data: {"type":"content_block_stop","index":0}
```

Earlier, the block opened in `content_block_start` as `{"type":"thinking","thinking":"","signature":""}` and streamed `thinking_delta` events. Safety-redacted reasoning isn't assembled this way: a `redacted_thinking` block is already whole when `content_block_start` arrives, possibly followed by an estimated token count.